A corporate development analyst has five years of forecast cash flows for an acquisition target and must convert them to today's value. He asks which time periods to apply and where the value beyond year five goes.

The discounting template in the dcf-model skill of Anthropic's financial-services repository shows the layout Claude uses in discounted cash flow (DCF) models. It discounts five years of unlevered free cash flow (FCF) using periods of 0.5, 1.5, 2.5, 3.5 and 4.5, with a discount factor and a present value (PV) for each year:

```csv
DCF Valuation,2024E,2025E,2026E,2027E,2028E,Terminal
Unlevered FCF ($M),XXX,XXX,XXX,XXX,XXX,
Period,0.5,1.5,2.5,3.5,4.5,
Discount Factor,0.XX,0.XX,0.XX,0.XX,0.XX,
PV of FCF ($M),XXX,XXX,XXX,XXX,XXX,
```

Three rows follow for the years after the forecast: terminal FCF, terminal value and PV of terminal value. The skill lists a wrong discount period for terminal value among common mistakes.